**Beta messages on Bedrock and Vertex, and computer use, in Python**

Beta messages became available on both the Bedrock client and the Vertex client of the Anthropic Python SDK on 2024-10-22. That day's release, version 0.37.0, also brought computer use to the SDK as a beta feature. The beta's identifier carries the same date as the release: `computer-use-2024-10-22`.